**Scope of the IP allowlist**

The IP allowlist (beta) for the Claude API applies to your entire organization. Any address left off it loses access to the covered endpoints, such as those for Claude Managed Agents agents, sessions and vaults, and to the Claude Console. To avoid a lockout, collect the public IPv4 and IPv6 addresses or ranges that traffic leaves from on every network the organization uses. An organization admin then adds all of them before saving. Home and mobile addresses can change without notice.